An application can measure a prompt first and then send it to Claude without the measurement eating into the rate limits for sending. Likewise, heavy message traffic doesn't reduce how many counting requests remain available in a minute. This holds because Anthropic keeps separate, independent rate limits for message creation and for the token counting endpoint, called in Python as `client.messages.count_tokens`.